**There's an `expires_at` timestamp on the batch object Claude's API returned. How far out is it, and how do I recognize these objects in my logs?**

A Message Batch object from the Message Batches API carries `"type": "message_batch"` and an `id` such as `msgbatch_01HkcTjaV5uDC8jWR4ZsDV8d`. Here are those fields with the timestamps from a sample batch:

```json
{
  "id": "msgbatch_01HkcTjaV5uDC8jWR4ZsDV8d",
  "type": "message_batch",
  "created_at": "2024-09-24T18:37:24.100435Z",
  "expires_at": "2024-09-25T18:37:24.100435Z"
}
```

In this sample, `expires_at` falls exactly one day after `created_at`, which lines up with the rule that a batch expires if processing does not complete within 24 hours. The download window is a separate limit: results stay available for 29 days after creation. Store the `id`, since you need it to poll the batch's status.